# Migration notes: what changes for retention when Claude workloads move between platforms

Two Claude offerings can share a cloud and still differ in who handles the data. The deciding role is the data processor, and a migration can hand that role from one company to another.

| Platform | Data processor |
|---|---|
| Claude API (`api.anthropic.com`) | Anthropic |
| Claude Platform on AWS | Anthropic |
| Claude Models on Google Cloud (Anthropic managed) | Anthropic |
| Claude in Microsoft Foundry | Anthropic |
| Amazon Bedrock | The cloud provider |
| Claude Models on Google Cloud (Google managed) | The cloud provider |

**From Amazon Bedrock to Claude Platform on AWS.** The processor changes from the cloud provider to Anthropic. A request for legacy zero data retention (Legacy ZDR, or ZDR), under which Anthropic does not store prompts or responses at rest after responding except to comply with law or combat misuse, goes to your Anthropic account representative.

**From Anthropic managed to Google managed on Google Cloud.** The processor becomes the cloud provider. Equivalent controls are described in that platform's data retention and compliance documentation, as they are for Amazon Bedrock.

**Among Anthropic-processed platforms.** The processor stays the same, but the ZDR contact can change. The Anthropic sales team handles the Claude API, and the account representative handles Claude Platform on AWS and Claude Models on Google Cloud (Anthropic managed). Claude in Microsoft Foundry has separate Legacy ZDR guidance that also states where ZDR is enabled.

**Whenever a move creates an organization.** On the Claude API, Claude Platform on AWS, and Claude Models on Google Cloud (Anthropic managed), ZDR is enabled organization by organization. It does not spread to sibling organizations under one account, so the Anthropic account team must turn it on for the new one.